**Review comments: `disable_parallel_tool_use` is in the wrong place**

*Context.* This pull request touches a Python SDK service that lets Claude update inventory records through the Claude API. The author wants to handle one update at a time, so the change tries to turn off parallel tool use, the default behavior that lets Claude call multiple tools in a single response.

*Comment 1: move the flag.* The draft passes `disable_parallel_tool_use` as its own argument, next to `model` and `max_tokens`. The Claude API does not define it as a top-level request parameter. It goes inside the `tool_choice` object, and what it does depends on that object's `type`. Here is the corrected call:

```python
client = Anthropic()

response = client.messages.create(
    model="claude-opus-5-6",
    max_tokens=1024,
    tools=[
        {
            "name": "update_stock",
            "description": "Set the stock count for one item",
            "input_schema": {
                "type": "object",
                "properties": {
                    "item": {"type": "string"},
                    "count": {"type": "string"},
                },
                "required": ["item", "count"],
            },
        }
    ],
    tool_choice={"type": "auto", "disable_parallel_tool_use": True},
    messages=[{"role": "user", "content": "Set bolts to 40 and washers to 75."}],
)
print(response.content)
```

*Comment 2: nothing else needs editing in the request.* The `tool_choice` line is the only difference from a standard tool use request. The tool definition and the messages stay as they were.

*Comment 3: handle zero calls.* With type `auto`, the limit is at most one tool call per response. A text reply with no call is still allowed, so the handler should check for a `tool_use` block before it reads one.

*Comment 4: tell the owners of the sibling services.* The Go and C# SDKs spell this field `DisableParallelToolUse`, while the Java and PHP SDKs spell it `disableParallelToolUse`. A search for the snake_case name can miss it in those codebases.